**Q: Both of my workers share one session store, so the session ID alone should be enough to resume from anywhere, shouldn't it?**

The working directory matters too. The Claude Agent SDK addresses each transcript in a `SessionStore` by a `SessionKey`, and that key includes `projectKey` (Python `project_key`), which encodes the working directory. Resume or continue from the store only from a working directory that matches the original run's. If the first worker ran in `/srv/app`, start the second worker in `/srv/app` as well. One exception exists in the TypeScript Agent SDK v0.3.234 or later: setting `CLAUDE_CODE_PROJECT_DIR_NAME` beside `CLAUDE_CONFIG_DIR` in a query's `env` option keys that query's entries and its `resume` and `continue` lookups by that name instead.